**Odd one: my script pulled Security posture results from the Compliance API at 9:00, I opened the Security posture page at 9:10, and the figures disagree. Which one is stale?**

Neither is a copy of the other. Each API request evaluates every control again, with `evaluated_at` recording when, and each load of the page runs its own evaluation. You compared two separate evaluations.

Two things can split them. A setting may have changed in those ten minutes. Or a setting may have failed to be read in only one of the two; in the response, look for entries with `status` `not_evaluated`. Apart from timing, the response omits some controls that the page counts and rates `failed` a failing automatic check with a Completed attestation in effect, which the page shows as Passed.